`project_id` and `region` are the arguments given to `AnthropicVertex` when Python code calls Claude Models on Google Cloud (Google managed). Setting `region` to `"global"` selects the global endpoint, and the client authenticates with Application Default Credentials. Because this example calls Claude Opus 5.6, the project needs data sharing turned on or zero data retention approved for that model; without either, the request returns a 403 error.

```python
from anthropic import AnthropicVertex

client = AnthropicVertex(project_id="MY_PROJECT_ID", region="global")

message = client.messages.create(
    model="claude-opus-5-6",
    max_tokens=1024,
    messages=[{"role": "user", "content": "Hey Claude!"}],
)
print(message)
```